**Weekly planning with Claude**

Claude can plan an upcoming week once the user has connected a calendar and an email inbox to it. It reads the two sources simultaneously, so it can notice links between meetings and messages that a person tends to miss while switching from one tool to another. The result is a structured overview that shows what needs attention during the week and when the schedule actually leaves time to deal with it.